Once a user has picked a specific ActVox assignment or @mention, and not before, the ActVox plugin for Claude has a component intended to carry that single item through. The sequence is taking the item, doing the work inside the workspace, reading back the result and submitting it for review. The component that follows these four steps is actvox-worker.